**Q: Any size limit on `.mcp.json` in Claude Code?**

Yes. Claude Code can't read a `.mcp.json` larger than 2097152 bytes, which is 2 MiB. A second condition applies too: the path has to be a regular file. When either check fails, you see one message that covers both cases:

```
Can't read .mcp.json: it isn't a regular file or is larger than 2097152 bytes
```

Because the wording doesn't say which condition tripped, look at both. Check the byte size of the file, and confirm that `.mcp.json` really is an ordinary file. This is the file that holds MCP (Model Context Protocol) server entries in the project-scope format.